An enterprise customer of You.com can have complex workflows automated. A user doing research can get an in-depth report built by analyzing multiple sources. Developers receive coding assistance, data visualizations can be analyzed, and users can configure customizable AI agents for specific tasks. Each of these You.com use cases relies on Claude, according to Anthropic's customer story on the company.